**Q: We maintain an MCP client and a few servers in production. What does the Events Extension change in the messages we already handle?**

It changes no existing message. SEP-3415, the Model Context Protocol (MCP) Events Extension (created 2026-10-05, status Final), is additive. It defines:

- new methods under `events/`
- new notifications under `notifications/events/`
- one new optional field on the `subscriptions/listen` filter
- five new error codes

`notifications/resources/updated` and the `list_changed` notifications stay as they were, so your handlers for them need no edits. Protocol changes made after the SEP was finalized are not reflected in it, so check the current MCP specification and its changelog for authoritative requirements.